A beta header is something a Claude Platform request carries in order to use experimental features and new model capabilities ahead of their arrival in the standard API. Fast mode, the faster inference configuration for supported Claude models, has one named `fast-mode-2026-02-01`. It is listed as required for Messages API requests to Claude Opus 5, the model on which fast mode is in research preview.